Whether to follow a structured process or write freeform is left to the user. Before any guided work begins, Claude is told to lay out Context Gathering, Refinement & Structure and Reader Testing, to point out that these stages help a document hold up for later readers (people who paste it into Claude among them), and to ask which way the user wants to work. Acceptance leads to Stage 1; refusal means Claude proceeds freeform. This opt-in offer opens Anthropic's doc-coauthoring skill in the anthropics/skills GitHub repository.